**Avoiding a second connection to the same Zoom RTMS stream**

An app that should never connect twice to one stream needs a record of the streams it has already joined. When a started event arrives, it looks up the stream's ID, returns early if the ID is present, and otherwise stores it before connecting:

```javascript
if (activeSessions.has(streamId)) {
  console.log('Already connected, ignoring duplicate');
  return;
}
activeSessions.set(streamId, Date.now());
connectToRTMS(payload);
```

A stopped event clears the entry with `activeSessions.delete(payload.rtms_stream_id)`. The record is a `Map` keyed by `payload.rtms_stream_id`, and the Zoom RTMS troubleshooting guide in the partner-built Zoom Plugin for Claude presents it as Duplicate Connection Prevention.